**`rbac_roles.permissions.list`**

`client.beta.organization.rbac_roles.permissions.list(rbac_role_id, **params)` is a beta method in the Anthropic Python SDK that lists the permissions of one RBAC (role-based access control) role. The role's ID is its first argument. The method calls GET /v1/organizations/rbac_roles/{rbac_role_id}/permissions and returns `SyncPageCursor[BetaRBACRolePermission]`, a cursor whose items are `BetaRBACRolePermission` objects.

```python
# client is an SDK client; params holds request parameters
permissions = client.beta.organization.rbac_roles.permissions.list(
    rbac_role_id, **params
)
```